Reading what was said in a remote session, meaning a Cowork session hosted in an Anthropic-managed cloud environment, takes a different Compliance API call from finding the session. Transcripts come from the messages endpoint. The call that enumerates sessions gives back metadata about each one and no transcript content, so a client that needs both uses both. The metadata-only listing is List remote sessions, `GET /v1/compliance/apps/sessions/remote`.